**Structure of a plugin folder in `org-plugins/`**

Each subdirectory of `org-plugins/`, the organization plugins directory of Claude Desktop on 3P, is one plugin, and the directory name is that plugin's canonical name. A folder can contain:

* `.claude-plugin/plugin.json`: the manifest
* `version.json`: the version that triggers updates, such as `{"version": "1.2.3"}`
* `.mcp.json`: the plugin's MCP servers
* `agents/`, `commands/`, `skills/`, and `hooks/`: sub-agents, slash commands, skills, and hooks, in the Claude Code plugin format